A Java backend for a car-sharing company reconnects to its support agent, reads every thread's history, and shows staff the same refund request twice, along with several that were settled hours ago.

The agent runs on Claude Managed Agents with async tools (beta, header `managed-agents-2026-04-01`), where the pending list needs careful building. The backend collects the custom tool calls, plus the calls whose `evaluated_permission` is `ask`. That field is `evaluatedPermission` in Java and PHP, and `EvaluatedPermission` in C# and Go. It keeps one entry per call, because the primary thread also lists its subagents' calls, which explains the duplicate.

Next it removes what is settled. A call with a result on the thread that made it is dropped, as is a built-in or MCP call with a confirmation on that thread. Further filters, such as one for `terminated` threads, follow.